**Code review: an async tool loop in Python for the Claude Messages API**

The agent under review uses async tools: it answers slow calls with a `tool_result` marked `status: "running"` and sends the outcome later as a late result for the same `tool_use_id`. Here `response` is the API response parsed as a dictionary.

```python
messages.append({"role": "assistant", "content": response["content"]})
if response["stop_reason"] == "end_turn":
    return
```

**Finding 1: the loop returns too early.** Claude can end its turn with a call still running, and this `return` means that the call's result is never sent. Continue until no call is running. After `end_turn`, wait for one of the running calls to produce a result, then send it in a `user` message. No wait call needs an answer on this path, and Claude's reply may call tools or end the turn again.

**Finding 2: every response is stored.** The response that ends a turn can arrive with no blocks in `content`. The API tolerates that empty message ahead of a late result, yet Claude might call the `wait` tool afterward and not report the result. Skip it:

```python
if response["content"]:
    messages.append({"role": "assistant", "content": response["content"]})
if response["stop_reason"] == "end_turn" and not running_calls:
    return
```

`running_calls` is the application's own record of unfinished calls. Once a response is skipped, take care when the result is ready, because two results for one call need a response from Claude between them.

**Finding 3: the new wait needs a bound.** Pick a limit that exceeds the duration of the slowest tool, and end the remaining calls with `failed` results when it expires.